**Verdicts in one place, explanations in a chat thread**

The team behind a comic-book lettering tool decides each security check in a meeting, then posts the reasoning in a chat thread that soon scrolls out of sight.

An attestation on the Security posture page in claude.ai keeps both together. It records how the organization stands on a security control, and Anthropic stores it in two parts. The fields hold structured details such as the control and the value chosen. The comment holds prose: the page can ask a question when someone attests, and the written answer saved with the attestation is the comment.

Anthropic stores the latest attestation for each control, so the team sees the current position and should not expect a running history. Some data-handling settings prevent saving comments, and in that case the page asks for no answer.